The claims of an Idira Secure Workload Access JWT-SVID, the token a workload exchanges for Claude API access through Workload Identity Federation, have four expected values. `iss` is the issuer URL you registered. `sub` is the SPIFFE ID that your federation rule matches. `aud` contains `https://api.anthropic.com`. The lifetime, `exp - iat`, is `3600` seconds or less, unless you raised the issuer's maximum. When `aud` is the field that doesn't match, request the JWT-SVID with the Anthropic audience.